**Comments on a proposal: an agent that re-keys invoices**

The proposal describes a Claude agent that copies invoice data from a supplier's web portal into a desktop accounting program, hosted on Claude Managed Agents and using the computer use tool. Three comments follow.

**1. The hosting plan does not work.** Claude Managed Agents does not offer the computer use tool. Desktop control goes through the Messages API, at `/v1/messages`, with the `computer` toolset or tool. On models that support the toolset, the declaration is a single entry in `tools`:

```json
{"type": "computer_toolset_20260801"}
```

Our application then executes each call Claude makes, in an environment we control.

**2. Check whether the desktop step is really needed.** The accounting vendor also ships a web version. If we use it, the whole job happens in webpages, and the browser use tool becomes the closer fit: it lets Claude navigate, read and interact with pages in a browser environment that we run. Computer use is justified if the agent must operate the installed desktop program.

**3. The hand-written agent loop can go.** The proposal budgets time for a loop and an approval step. The Python and TypeScript SDKs include a computer toolset class for `computer_toolset_20260801`, currently in beta. With it, the SDK runs the loop and the approval callback we pass in. We supply the driver, either by starting from a partner's driver or by writing one ourselves in Python or TypeScript. Before estimating the work, the author should look at the complete Docker-based reference implementation at `github.com/anthropics/claude-quickstarts/tree/main/computer-use-demo`.